**Who can remove Slack channels from Claude Tag in code**

Only a Claude Enterprise organization can script tasks such as deleting the data that Claude Tag holds for a retired Slack channel. A developer planning that automation should confirm the organization's plan first and expect beta status. The interface for this work is the Claude Tag API, and the beta header that identifies it is `experimental-claude-tag-2026-10-21`.